The `/` menu in chat on claude.ai or the Claude desktop app lets you choose a plugin's skill yourself. Type `/` in the message box, and the menu lists your skills with the name of the plugin each one came from. Narrow the list by typing the plugin's name or this pattern, then select the skill:

```
plugin-name:skill-name
```

Picking is optional, since Claude also loads a plugin's skill when the task you describe matches it.